**Questions and answers on the Claude Code team's artifacts**

These answers draw on Kevin Martin's December 16, 2026 article "How the Claude Code team uses Artifacts." There, an artifact is anything Claude makes for you, an ephemeral one is useful only briefly, and a living one provides lasting value.

**What is a "midput"?**
It is the user research (UXR) team's word for half-finished work that Claude makes between inputs and outputs. In software development, an idea or hypothesis is often the input, a prototype artifact is the midput, and a formal CR is the output if the prototype holds up.

**Has the team used an artifact to test an idea?**
Yes. Claude built an engineer a timeline showing where time goes in product rollouts. Some bars were much longer than the rest, and the engineer formed a hypothesis that turned out false when Claude checked it. The timeline was refreshed once, for that check.

**How did the team collect feedback in person?**
At an October gathering of Claude Code community members in its office, the team had Claude add guests' comments to one temporary artifact. The feedback was organized by category by the end of the night, ready for finding common themes and acting on them.

**What happens to meeting whiteboards?**
On calls in Claude Meetings (beta), the team asks Claude to start a whiteboard that visualizes the discussion and tracks shared thoughts. It often feeds another working session as raw input and is discarded after processing.

**Which artifact follows a product after launch?**
A standing dashboard does, and it is a living artifact. The Data Science team creates it with Claude Data, and connectors supply live data for KPIs and trend lines. It becomes the team's reference on the product, and Claude adds metrics on request.